The `session.status_idle` event in Claude Managed Agents (beta on the Claude API and Claude Platform on AWS) carries two fields that can flag a refused turn, meaning one that a safety classifier stopped. Count the turn as refused when either `stop_reason.type` or `stop_details.type` equals `"refusal"`. Both need reading. `stop_reason.type` can be `"end_turn"` even though the turn was refused. `stop_details` is `null` on every turn that was not refused, but it can also be `null` on a refused one, so a `null` value proves nothing on its own.